# One job, four price tags: standard, batch, and fast mode on Claude Fable 5.2

Suppose a monthly job reads 5 million uncached input tokens and writes 1.5 million output tokens. MTok means one million tokens, prices are in USD, and Claude Mythos 5.2 has the same prices as Claude Fable 5.2. The comparison holds token counts equal in every row.

| How the job runs | Input rate | Output rate | Arithmetic | Total |
| --- | --- | --- | --- | --- |
| Claude Fable 5.1, standard | $10 / MTok | $50 / MTok | $50 + $75 | $125 |
| Claude Fable 5.2, standard | $8 / MTok | $40 / MTok | $40 + $60 | $100 |
| Claude Fable 5.2, batch processing | $4 / MTok | $20 / MTok | $20 + $30 | $50 |
| Claude Fable 5.2, fast mode | $16 / MTok | $80 / MTok | $80 + $120 | $200 |

The first row's rates also apply to Claude Mythos 5.1. Fast mode for Claude Fable 5.2 is offered in Messages API requests on the Claude API, both Claude Models on Google Cloud offerings, and Claude in Microsoft Foundry deployments hosted on Anthropic.

Prompt caching has separate rates. On Claude Fable 5.2, a 5-minute cache write costs $10/MTok, a 1-hour cache write costs $16/MTok, and a cache read costs $0.20/MTok. The read price is 0.025 times base input ($8 × 0.025) and covers hits and refreshes. Claude Fable 5.1 and Claude Mythos 5.1 use that same multiplier.

Token counts themselves are the uncertain part of an estimate for agent workloads. Claude Fable 5.2 delegates to subagents more or less depending on the harness and tasks, and it delegates readily in an agentic coding product whose prompts invite delegation. Subagents can make up a large part of a session's cost, so include their tokens in the totals.